Tomás runs the knowledge base for a university library's help desk. He has been pasting passages into a chat window one at a time, copying the short recaps into a spreadsheet, and losing track of which recap belongs to which passage.

The summary-generation step of the Claude Cookbook guide on retrieval augmented generation (RAG), published July 2, 2024, turns that chore into a Python script with three stages. First, it loads the original document chunks, the pieces into which the documents were divided. Second, Claude writes a 2-3 sentence summary for each chunk. Third, the original content and its summary are stored together in a new JSON file, `data/anthropic_summary_indexed_docs.json` in the guide's example. The guide's own function is called like this:

```python
generate_summaries('data/anthropic_docs.json', 'data/anthropic_summary_indexed_docs.json')
```

Tomás would substitute his own input and output paths.